**First thing to check when Claude's boxes miss their targets**

When rectangles returned by the Claude API land away from the tables or fields they describe, start by computing the image's cost in 28×28 pixel patches and comparing it with the model's budget: 1,568 on the standard tier, 4,784 on the high-resolution tier. Developers often confirm only that width and height are under the maximum edge length and conclude that no scaling took place. A resize that went unnoticed for this reason is the most common source of misalignment, and its trigger is the visual token limit.